**How to read fields from a `.claude/plugin-name.local.md` file in bash**

These steps follow the complete example script in the parsing-techniques reference of the plugin-settings skill, part of Anthropic's plugin-dev toolkit for Claude Code plugins. The settings file is markdown with YAML frontmatter, meaning `key: value` lines between two `---` markers.

1. Begin the script with `#!/bin/bash` and `set -euo pipefail`, and put the path in a variable. The sample uses `SETTINGS_FILE=".claude/my-plugin.local.md"`. The steps below cover the parsing stage, which runs when the file exists. Validation, an exit for a disabled plugin and the plugin's own logic come afterwards.

2. Pull out the frontmatter a single time and keep it in a variable, so that each field is read from that cached copy rather than from the file:

```bash
FRONTMATTER=$(sed -n '/^---$/,/^---$/{ /^---$/d; p; }' "$SETTINGS_FILE")
```

3. Extract each field with `grep` and `sed`, and on the very next line give it a fallback using bash default expansion (`${NAME:-default}`), which substitutes the default when the value is empty:

```bash
ENABLED=$(echo "$FRONTMATTER" | grep '^enabled:' | sed 's/enabled: *//')
ENABLED=${ENABLED:-true}

MAX_SIZE=$(echo "$FRONTMATTER" | grep '^max_size:' | sed 's/max_size: *//')
MAX_SIZE=${MAX_SIZE:-1000000}
```

4. For the string field `mode`, add a second `sed` that removes surrounding double quotes before the default is applied:

```bash
MODE=$(echo "$FRONTMATTER" | grep '^mode:' | sed 's/mode: *//' | sed 's/^"\(.*\)"$/\1/')
MODE=${MODE:-standard}
```

Only `mode` gets this extra step in the sample. The boolean `enabled` and the numeric `max_size` are read without quote stripping, so `mode: "strict"` and `mode: strict` both yield `strict`, while the other two fields keep whatever characters follow the colon and spaces.